Categorizing and matching transactions, reconciling accounts, and closing the books are accounting jobs that can be carried out from within Claude. The Claude marketplace lists a plugin whose description includes all of them, alongside its ability to run financial reports. For a user who needs these tasks done on client books, the plugin in question is Intuit Accountant Suite.